**I want my titles, axis labels and attribution lines to match the initiating-coverage skill's house style. What do its mandatory revenue and DCF charts have in common?**

Three elements are shared by the two revenue charts and the DCF sensitivity heatmap in Task 4 of the initiating-coverage skill, from Anthropic's anthropics/financial-services repository. Axis labels are bold and 12-point. Titles are bold, 14-point, numbered "Figure N - ..." and set with `pad=20`. A 9-point italic gray attribution line is placed with `fig.text(0.12, 0.02, ...)`:

```python
ax.set_xlabel('Year', fontsize=12, fontweight='bold')
ax.set_title('Figure 4 - Revenue by Geography (2020-2029E)',
             fontsize=14, fontweight='bold', pad=20)
fig.text(0.12, 0.02, 'Source: Company data, [Firm] estimates',
         fontsize=9, style='italic', color='gray')
```

The wording of that line differs. Both revenue charts use the template "Source: Company data, [Firm] estimates", while the heatmap uses "Source: [Firm] estimates".